**Checking a Claude dream from the command line**

To see a dream's status, output memory store or token usage from a shell, put its ID in `DREAM_ID` and your key in `ANTHROPIC_API_KEY`, then run the command below. Dreams are asynchronous Claude API jobs, currently in research preview, that write a reorganized version of a memory store.

```bash
curl https://api.anthropic.com/v1/dreams/$DREAM_ID -H 'anthropic-version: 2026-10-21' -H 'anthropic-beta: dreaming-2026-04-21' -H "Authorization: Bearer $ANTHROPIC_API_KEY"
```

This curl call invokes the Get a Dream endpoint, `GET /v1/dreams/{dream_id}`, which answers with a `BetaDream` object.